**Send `client_secret` alongside the assertion fields, or instead of them?**

*My Sign in with Claude app has a client secret. I thought every request needed `client_assertion` too, so I've been planning to include all three fields.*

Send it instead of them. A client assertion is a short-lived JWT from an identity provider, and only some apps use one. The options in Sign in with Claude (beta) are:

| App | Fields |
|---|---|
| Client assertion | `client_assertion_type` and `client_assertion` |
| Client secret | `client_secret` in place of those two |
| Public client | Neither assertion field |

Yours is the second row, so `client_secret` replaces both assertion fields. A public client has no client assertion at all, so it leaves out the two fields and also the function that reads the JWT from the file named by `CLIENT_ASSERTION_FILE`.